**Case comparison: two Claude API workloads, two shortlists**

The same sizing method gives different answers depending on where tokens go. A *ceiling* is the most a cost lever could save before validation.

*Workload A: a long-running agent.* Every turn resends the system prompt, a large set of tool definitions and the conversation so far, and little of it is cached. Prompt caching has a large ceiling. Anthropic's published range for agent loops, a several-fold reduction at high hit rates, works as a sanity bound on the estimate, with current figures on the Cost Optimization page. Input hygiene is also worth sizing. Its ceiling is the share of input spend going to reference material, tool schemas or oversized media that could be removed or deferred, and the tool schemas here fall in that share.

*Workload B: a transcript summarizer.* Each request carries a short instruction and a different long transcript. The usage report shows a high `uncached_input_tokens` count, which looks like a caching opportunity. Reading the request code shows otherwise: nearly all of those tokens are unique per-request payload, which can never be cached. The caching ceiling is small, as it would also be on a workload that already caches well. With little reference material, no tool schemas and no media, the input-hygiene ceiling is small too.

For B, neither lever earns an eval cycle. A lever is cut from the shortlist when its ceiling is a small fraction of the bill, or when the savings would not repay the paid runs and effort needed to validate it. On any given workload, most levers are cut this way.